Showing more or less text in thinking blocks leaves the bill, the signature and Claude's generated content untouched in the Claude Messages API. The setting responsible is `thinking.display`, which may differ from one request to the next. `"summarized"` and `"omitted"` work without a beta header, `"updates"` requires `thinking-display-updates-2026-08-18`, and `"titles"` requires `thinking-display-titles-2026-12-01`. It accompanies the `"adaptive"` and `"enabled"` thinking types.